A market-research startup caps spending on each competitor report that its agent writes. A long report stops partway, and the app marks it as failed for good. An analyst tries typing "please continue", and the work stays stopped.

In Claude Managed Agents, this is a session (one run of the agent) that hit its budget. The event stream delivers `session.status_idle` with a `stop_reason` of `budget_reached`. The client's event loop should break on it, as it does for every idle `stop_reason` except `requires_action`. Unlike the terminal reasons, though, `budget_reached` leaves the session resumable. Only changing the budget or removing it resumes the work, which is why the analyst's message didn't help.

The app should label the report as paused and offer a way to change or remove the cap. A budget's amount is in cents, so "500" means $5.